# Slash commands in Claude Code cloud sessions

A cloud session is a Claude Code session that runs on cloud infrastructure and can be started from the browser at claude.ai/code, the mobile app, the Desktop app, or the terminal. Its support for Claude Code's built-in commands depends on what each command does in the terminal.

**Commands that produce text output** are supported. Outside the threads of a project (a project has Claude start and track many cloud sessions for one body of work), three context commands work. `/context` shows what the context window currently holds. `/compact` summarizes the conversation to free up space and takes optional focus instructions, such as `/compact keep the test output`. `/clear` begins a fresh conversation with empty context while staying in the same cloud session.

**Commands that only run in the terminal interface** aren't available. `/resume` is one example.

**Commands that open a picker or panel in the terminal** behave differently:

- `/model`, `/effort`, `/color`, and `/rename` don't open the picker or slider. You pass the value as an argument, as in `/model sonnet`. Each argument form is subject to that command's availability notes.
- `/fast` toggles fast mode for the session. Two conditions apply: fast mode must be available on your account, and the session's environment must run Claude Code v2.1.271 or later.
- `/config`, typed in the browser at claude.ai/code, opens **Settings > Code**. A setting for the cloud session itself is changed by setting an environment variable on the cloud environment, the saved configuration that controls network access, environment variables, and setup scripts. In a session that reads the repository's `.claude/settings.json`, committing the key to that file is an alternative.